The Usage and Cost API, the legacy reporting API for Claude Console organizations, has five common uses. Daily usage reports track trends in token consumption. Cost attribution allocates expenses by workspace for chargebacks. Cache efficiency work measures and optimizes prompt caching. Budget monitoring sets up alerts for spending thresholds, and CSV export generates reports for finance teams. The Claude Cookbook has detailed implementations.